**Q: I gather that even the wording of encoder error messages had to match Python in the run1-toml port. Correct?**

Correct. Amendment A2 to the run1-toml rulebook in anthropics/code-migration-kit-with-claude-code mapped encoder-side `ValueError` and `TypeError` from toml 0.10.2 to TypeScript's `Error` and `TypeError` with byte-identical messages, because messages are part of the parity surface, the behavior compared between the two versions. Null handling got one allowance. A `null` reaching `dump_value` renders as "null" where Python prints "None", and A2 accepted that difference as parity-normalized. A `null` inside an inline table must still be emitted and never skipped.